A developer at a video-hosting company is debugging a setup script that lists and registers the organization's encryption keys. He searches the Data Access audit logs, where he expects the script's calls to appear, and finds no trace of the key requests.

He is looking in the wrong log type. Claude Models on Google Cloud (Anthropic managed), whose service name is `claude.googleapis.com`, uses two audit log types: Data Access and Admin Activity. Most routes are recorded as Data Access. The encryption key routes under `/v1/organizations/external_keys` are an exception, and Google Cloud writes them to Admin Activity audit logs.

The exception applies to all five routes, reads included. Both of these appear under Admin Activity, alongside the create, update and delete calls:

```
GET /v1/organizations/external_keys
GET /v1/organizations/external_keys/{external_key_id}
```

Pointing the search at Admin Activity logs is the fix.